**I'm the cloud admin and was told to "do the EFS setup." Where does my part end?**

For Enterprise Frontier Safeguards (EFS, in beta) on Claude Models on Google Cloud (Anthropic managed), your job is to run a setup file that comes from the Claude Console. That file creates the Google Cloud Storage bucket and a key, and it gives Anthropic access.

The remaining work belongs to other roles. An Organization Admin works in the Claude Console to connect the bucket, turn on EFS for each workspace and attach any key. Once setup is finished, your company's reviewers review Safety Cases. The bucket's cloud account and region should be chosen before you start.